**`.claude-plugin/marketplace.json` (Claude Desktop on 3P)**

`.claude-plugin/marketplace.json` is the file that lists the plugins in a git-hosted plugin marketplace. It is created at the repository's root and follows Claude Code's marketplace format. This example names the marketplace and its owner, then lists one plugin whose `source` is a folder in the same repository:

```json
{
  "name": "acme-internal",
  "owner": { "name": "Acme IT" },
  "plugins": [
    {
      "name": "expense-policy",
      "source": "./plugins/expense-policy",
      "description": "Answers questions about Acme travel and expense policy"
    }
  ]
}
```